**`stop_reason` is where `schema_enforcement_failed` appears**

`stop_reason` is the field to read for `schema_enforcement_failed`, which models later than Claude 5.5 can return when structured output misses its schema. A stream carries it in the `message_delta` event. The Claude API doesn't treat it as an error, so the status code is 200, and `stop_details` is `null` (`None` in Python, `nil` in Ruby, `Optional.empty()` in Java). Four cases differ from this description: Amazon Bedrock, message threads, batch results and OpenAI SDK compatibility.